The customer-inquiry-intake skill in Anthropic's Claude for Manufacturing plugin scores bid or no-bid immediately on what is known and never waits for the customer's answers, since most RFQs arrive with at least one gap. While questions remain open, the recommendation is marked provisional and names the specific unanswered questions that would change it, for example "if the material is 4140 rather than 4130 this becomes a no-bid." The estimator then knows which answer to chase.